**Q: My sister loves trivia and I'd like to make her a little quiz game for her birthday, maybe a card game for my own site later on. Am I right that Claude's Video Game Studio plugin is meant for that kind of thing too, and not only action games?**

Yes, both plans fit. The Video Game Studio plugin in the Claude marketplace comes with a skill called `video-game-studio`, whose description names seven kinds of game: platformer, racing, shooting, puzzle, quiz, card and arcade. Quiz and card games sit on that list right beside the action genres. The same description adds "also as a present or for a website," which matches a birthday gift for your sister and a game intended for your own site.